**Finding names that Claude Desktop's managed marketplace sync would reject**

Claude Desktop's managed marketplace sync rejects some marketplace and plugin names. A plugin author can learn whether a name is affected by validating in Claude Code, which has warned about such names since version 2.1.221 added the check on August 4, 2026. The command that prints these warnings is `claude plugin validate`.